# Comparison: Capturing Webhooks Versus Logging API Calls in a Zoom Integration

Traffic in a Zoom integration runs in two directions: Zoom sends webhooks (event notifications) to your server, and your code sends requests to the Zoom API. The testing guide in the Zoom plugin, a partner-built Claude plugin in Anthropic's knowledge-work-plugins repository, suggests a different tool for each.

| | Webhook replay tool | Axios request logging |
|---|---|---|
| Direction | Zoom to your server | Your code to the API |
| Output | One JSON file per webhook | Console lines |
| Purpose | Reload a payload and run it through the handler again | Debug calls as they happen |
| Recorded | The whole request body | Method, URL, status and any error body |

On the inbound side, the `/webhook` route stores each body under a name made of a timestamp and the event name, and then handles the event as usual:

```javascript
app.post('/webhook', (req, res) => {
  const filename = `webhooks/${Date.now()}_${req.body.event}.json`;
  fs.writeFileSync(filename, JSON.stringify(req.body, null, 2));
  
  // Process normally...
});
```

Outbound calls are observed with interceptors, hooks that the axios HTTP client runs on every request and response:

```javascript
axios.interceptors.request.use(config => {
  console.log(`-> ${config.method.toUpperCase()} ${config.url}`);
  return config;
});

axios.interceptors.response.use(
  response => {
    console.log(`<- ${response.status} ${response.config.url}`);
    return response;
  },
  error => {
    console.error(`<- ${error.response?.status} ${error.config?.url}`);
    console.error('Error:', error.response?.data);
    throw error;
  }
);
```

The request hook prints the HTTP method in capitals with the URL and hands the config back. Each successful response produces a line with its status and URL. A failure goes to the error handler, which logs `error.response?.status`, `error.config?.url` and `error.response?.data` before rethrowing, so the calling code still receives the error.